An architect at a market research agency is designing a service that transcribes interviews. Some researchers will upload recordings from their laptops, and others will paste a link. She wants to know whether a single request format can cover both.

For Zoom Scribe fast mode, the synchronous transcription path, the partner-built Zoom plugin in anthropics/knowledge-work-plugins advises against it. Its troubleshooting guide, "Common Drift and Breaks", recommends one clear model per service boundary:

- The client uploads multipart to the app's backend.
- The backend upload proxy sends `multipart/form-data` to `/aiservices/scribe/transcribe`.
- A backend URL-based submit sends a JSON body with a `file` URL.

The guide's preferred fix is to keep uploaded files and URL-based files as two separate request paths instead of forcing both through one JSON shape. A mismatched shape shows up as long-pending browser requests and backend timeouts or empty upstream replies.